"Which numbers do I send to the print shop, and which go on the website?" asks a graphic designer documenting a palette for the first time. The applying-brand-guidelines skill in Anthropic's claude-cookbooks repository handles this in its sample `REFERENCE.md`, written for the made-up Acme Corporation, by keeping two tables. Each digital color gets a hex code, RGB values and an intended usage. Acme Blue is #0066CC, or 0, 102, 204, for primary headers and CTAs (calls to action), and Error Red is #DC3545 for errors and negative values. Other usages include body text, positive values, warnings, muted text and backgrounds. The print table lists CMYK ink values and a Pantone match instead: Acme Blue is 100, 50, 0, 20 and Pantone 2935 C, and Acme Navy is 100, 50, 0, 60 and Pantone 2965 C.